**`unauthorized_client` from Claude Platform OAuth: meaning, side effects, who fixes it?**

It means your OAuth app isn't set up for the request you made. What else you should know depends on the endpoint.

From the pushed authorization request (PAR) endpoint or the token endpoint, the error has no destructive side effect: it uses up no authorization code and revokes no refresh token. Don't discard a stored refresh token on the assumption that this error revoked it.

From the revocation endpoint (`https://auth.claude.com/v1/oauth/revoke`), the remedy is to contact Anthropic support, or your Anthropic account team if you have one.

Claude Platform OAuth is a Beta Service, so endpoints and behavior can change during the beta.